Suppose you want Claude Code to hold all models to medium effort (depth of reasoning) except Sonnet 4.6. On v2.1.267 or later, set the general cap at the top level and override it under `modelSettings`, where `"max"` lifts the cap for that model:

```json
{
  "maxEffortLevel": "medium",
  "modelSettings": {
    "claude-sonnet-4-6": {
      "maxEffortLevel": "max"
    }
  }
}
```

The per-model `maxEffortLevel` overrides the general one only inside the settings source that contains both. Sonnet 4.6 remains subject to any cap that a different source sets.